**How the certificate option shapes expiry tracking for a Claude Enterprise MCP tunnel**

Whoever installs the tunnel stack for a Claude Enterprise MCP tunnel picks one of three certificate options: setup token, your own CA, or your own server certificate. The stack depends on a connect token, a server certificate and a certificate authority (CA), and requests through the tunnel fail as soon as any one of them expires. The option decides where each expiry date lives and what has to happen before it arrives. Every credential that applies needs a reminder of its own.

*Common to all three options.* The connect token's expiry date appears on the tunnel's page in claude.ai. Replace the token ahead of that date.

*Setup token.* Setup creates the CA, and the tunnel's page lists the day it expires. That CA has to be replaced before then. The server certificate's date is found in your install, and the task there is to confirm that renewal runs.

*Your own CA.* The CA's date is again on the tunnel's page, but the deadline comes sooner: replace the CA more than 90 days before it expires. The page's warning appears at 30 days, which is too late for this option. The server certificate is handled as under the setup token option, by reading its date in your install and confirming that renewal runs.

*Your own server certificate.* You set both remaining dates, for the server certificate and for the CA behind it. The check on the stack's daily renewal does not apply, so you renew the certificate and replace its CA yourself. Every `kubectl apply` install uses this option.